**Just want one page of Message Batches plus the cursor. Anthropic Python SDK. Where are they?**

Both are attributes of the page object that the list call returns. The items on that page are in `data`, and `last_id` is the cursor for the next page:

```python
from anthropic import Anthropic

client = Anthropic()
first_page = client.messages.batches.list(limit=20)

print(first_page.last_id)  # next page cursor
for batch in first_page.data:
    print(batch.id)
```

Looping over `first_page.data` goes through that page's items. This differs from looping over the list call itself, which auto-paginates and keeps fetching further pages as needed. If you use the async client, `await` the list call first and then read the same two attributes.